# The Lifecycle of a Custom Skill for Claude: Versions and Removal

Custom skills are expertise packages that an organization builds to teach Claude its workflows. After the first upload, a skill can be revised through versions and removed when it is no longer needed.

## Two identifiers

The skill ID names the skill and stays the same across updates. A version ID names one upload of the skill's files, so each update gets its own and the change can be tracked. In the Claude Cookbook notebook "Building custom Skills for Claude," published October 15, 2025, the Financial Analyzer began with tech, retail, financial and manufacturing benchmarks, and a later version under the same skill ID added healthcare.

With the Anthropic Python SDK, the details of a new version are on the returned object:

```python
from anthropic.lib import files_from_dir

version = client.skills.versions.create(skill_id=skill_id, files=files_from_dir(skill_path))
print(version.id)          # ID of the new version
print(version.created_at)  # when the version was created
```

## Revising

An update begins on disk. The developer enhances the files in the skill's local directory, such as `interpret_ratios.py` in `analyzing-financial-statements`, uploads that directory as a new version of the existing skill ID, and finishes by testing the result.

## Removing

When testing is over, skills can be removed from a workspace selectively. The notebook defines a helper for this, `review_and_cleanup_skills(client, dry_run=True)`, where a dry run is a preview that deletes nothing.

```python
review_and_cleanup_skills(client)                 # shows what would be deleted
review_and_cleanup_skills(client, dry_run=False)  # permanently deletes
```

The preview is the default. Passing `dry_run=False` permanently removes the skills that the notebook created, while other skills in the workspace are listed in the report and left in place.